**Reading and changing the Cisco/Polycom room account setting**

To look at the Cisco/Polycom room account setting through the Zoom Conference Room Connector API, send a GET request to `/crc/managed_rooms/account_setting`; the operation ID is `getCiscoPolycomRoomAccountSetting`. Changing that setting takes a PATCH request to the identical path, identified as `UpdateCiscoPolycomRoomAccountSetting`. The Zoom plugin for Claude, in Anthropic's knowledge-work-plugins repository, lists this pair in its `crc.md` reference as the whole of the tag named Account.